Creating a task and referring to an existing one use different metadata keys in SEP-1686, the Model Context Protocol (MCP) Tasks proposal created on 2025-10-20. The request that creates a task puts its ID in `_meta` under `modelcontextprotocol.io/task`. The proposal's example messages for reading state (`tasks/get`) and fetching a result (`tasks/result`), requests and responses alike, point to the task under `modelcontextprotocol.io/related-task` instead:

```json
"modelcontextprotocol.io/related-task": {
  "taskId": "786512e2-9e0d-44bd-8f29-789f320fe840"
}
```

Both keys are from the experimental design recorded for the `2025-11-25` specification; the draft specification shifts tasks to the `io.modelcontextprotocol/tasks` extension.